A developer runs a programming tutor that calls the Claude API. Now and then the model declines a question, so she wrote a wrapper that spots the refusal, picks a second model, sends the whole request again and stitches the results together. The wrapper is one more piece of code to maintain.

Claude Platform has a beta feature for this job, called server-side fallback. When a request is refused, the API retries it on another model inside the same API call and returns one response, so her code does not make the second request itself. In the Python SDK she calls `client.beta.messages.create` with `fallbacks="default"` and `betas=["server-side-fallback-2026-07-01"]`, on a supported model such as `claude-opus-5-6`. She should still check the stop reason, because a value of `refusal` means that no model answered.